EFS (Enterprise Frontier Safeguards, a beta on Claude Platform on AWS) sits outside your Business Associate Agreement (BAA) and isn't HIPAA-eligible. Do not send protected health information (PHI) to any workspace that uses it. Run PHI workloads in a separate organization that has HIPAA readiness turned on. Be aware that HIPAA readiness needs a BAA with Anthropic, and that BAA rules out EFS on two other platforms.